**Decision guide for administrators: reducing shell prompts in Claude Desktop Code sessions**

Users report that Code sessions in Claude Desktop keep asking before shell commands, even though you deployed a sandbox through `allowedEgressHosts` (network) and `allowedWorkspaceFolders` (filesystem). Work through these questions before changing anything.

**Which mode are they using?** In Manual and Accept edits modes, frequent prompts are normal. Sandboxed shell commands go through Claude Code's regular permission flow, and many of them require the user's approval there.

**Has anyone enabled automatic approval?** The relevant Claude Code setting is `sandbox.autoAllowBashIfSandboxed`, and its default is off. Unless it has been set to `true`, being sandboxed earns a command no exemption from prompts in those two modes.

**Do you want fewer prompts?** You can set `sandbox.autoAllowBashIfSandboxed` in Claude Code managed settings, and with the value `true` most sandboxed commands run unasked. If you prefer that users keep approving commands, leave the default.

**What else could the change affect?** Claude Code managed settings can replace the sandbox, and other policy values, that Claude Desktop supplies. Study how the managed settings interact with Claude Desktop before you add the key, so that an edit meant to cut prompts does not displace the sandbox you configured.

**Does the sandbox run on these machines?** The setting concerns sandboxed commands. Claude Code doesn't sandbox shell commands on Windows devices, and Linux machines without `bubblewrap` and `socat` run commands unsandboxed.